*Quality not checked* is the interim tag among the three used on diffs in a measured latency search, where many changes to a Claude API workload are weighed on an eval. It applies when two things hold together: the change's status in the options table is kept, dropped or can't tell, and the change has not yet met the eval. Once the change does meet the eval, the tag becomes *measured*. A change whose status is "not tried" never takes this tag, since its diff is *proposed*.